**Preparing the host before Claude downloads anything**

Before an agent built on Claude saves files from the web, make the destination folder by hand or in your deployment scripts, set its mode to `0700`, and mount it using three options: `noexec,nosuid,nodev`. Then look at how your browser driver reports failures. Exception messages can reveal a URL or a filesystem path, so substitute constant wording such as "download failed". That wording goes in the `error` field of the `download_failed` state change in the browser toolset, which is in beta in Anthropic's TypeScript and Python SDKs.